**Scope of `max_tokens` when server tools are used**

In the Claude Messages API, `max_tokens`, the cap on generated tokens, applies to each call to the requested model rather than to the request as a whole. One `POST /v1/messages` request that uses server tools can call the model more than once. As a result, the output token count reported in `usage.output_tokens` can be larger than the `max_tokens` value that was sent.